**Decision guide: fix it yourself, look it up, or call Anthropic**

When an Admin API request for customer-owned storage fails, the cause determines who can act. Customer-owned storage belongs to Enterprise Frontier Safeguards (EFS, in beta), and an External Storage is Anthropic's record of your Amazon S3 bucket.

**Start by reading the reason.** A refused request makes the Anthropic SDK call fail. The error's text carries the full response body, where `error.details.error_code` is the field to check. In the Rust SDK the text omits the body, so use `error_code()` on the API error.

**If the response tells you to contact your Anthropic account team,** do that. Your organization is able to make these requests, but Anthropic has not approved it for customer-owned storage.

**If the code is `organization_not_eligible`,** customer-owned storage is not available to your organization.

**If the bucket was registered earlier,** look up the record instead of creating another. A second registration of one bucket is refused, and this request lists your External Storage so that you can find the first:

```
GET /v1/organizations/external_storage
```

**If activating the bucket fails,** compare the bucket's location with the `region` in `provider_config`, the object that identified the bucket at registration. Activation does not succeed when the bucket is somewhere other than the region you gave. The value also has to be one of the AWS regions that Anthropic supports.